Refusal fallback middleware is not part of the Claude API Rust SDK (the `anthropic` crate, in beta). Its replacement is server-side `fallbacks`, which covers the case of falling back to another model after a refusal. Where a platform doesn't offer server-side `fallbacks`, the application has to do the work itself by retrying the request on the fallback model.